**The "Sandbox blocked" line in Claude Code**

"Sandbox blocked" was a line that Claude Code displayed above the input. Version 2.1.354, released December 21, 2026, removed it. Information about sites that the sandbox blocked appears in two other places. The blocked sites show under the command that was blocked, and the notice saying that a background command ended gives the number of blocked sites.